**Strip or drop: comparing two recoveries from Claude's history-editing 400**

Claude Fable 5.2, Mythos 5.2, Fable 5.1, Mythos 5.1, Opus 5.6, Sonnet 5.6 and Opus 5.5 can reject a returned thinking block as "bound to a different conversation" once earlier history has been edited. Sending the same body again never helps, which leaves two ways to alter the request.

**Option A: strip blocks in your own code, then retry once.**

- The scope is wider than the error suggests. The named block goes, and so does each thinking block that follows it.
- Two history shapes widen it further. If any message has `role: "system"`, or two neighbouring messages share a role, remove every thinking block in the conversation.

**Option B: resend with `"drop_block"`.**

```
anthropic-beta: thinking-binding-controls-2026-08-01
```

```json
"thinking": {
  "type": "adaptive",
  "block_binding": {"prefix_mismatch_behavior": "drop_block"}
}
```

- `prefix_mismatch_behavior` governs blocks that fail the check. Its other value, `"error"`, makes the request fail.
- The header is mandatory. Leaving it out swaps one 400 for another that ends `block_binding: Extra inputs are not permitted`.
- Four platforms offer the beta: the Claude API, Claude Platform on AWS, Amazon Bedrock and Vertex. Foundry support is unconfirmed.

**Choosing.** On the four platforms with the beta, either option works, and Option B saves writing removal logic. A Foundry deployment should plan around Option A, since the beta cannot be assumed there.

Both options rescue only the request at hand. The harness that changed the system prompt, tool list or earlier messages still has to be fixed so that it stops editing history.